**Reference: general, project and collection tools in the OpusClip plugin for Claude**

OpusClip is a plugin that turns long videos into short clips inside Claude, according to its page in the Claude marketplace. That page lists 24 tools, and every name begins with the prefix `opusclip_`. Twelve of them, half of the list, are grouped below. The other twelve deal with reading and editing clips and with social publishing.

**General tools.** The list opens with these three names:

```
opusclip_whoami
opusclip_get_usage
opusclip_list_brand_templates
```

**Uploads and projects.** Four tools relate to bringing footage in and handling projects. One has "upload link" in its name, and the other three pair a verb (submit, list, share) with the word "project" or "projects":

```
opusclip_create_upload_link
opusclip_submit_project
opusclip_list_projects
opusclip_share_project
```

**Collections.** A collection is a group into which a user organizes clips. The plugin has five collection tools:

```
opusclip_create_collection
opusclip_list_collections
opusclip_list_clips_in_collection
opusclip_add_clip_to_collection
opusclip_export_collection
```

Two of the collection names start with the same verb and are easy to confuse. The name `opusclip_list_collections` refers to the collections themselves, while `opusclip_list_clips_in_collection` refers to the clips within one. The other three collection tools use the verbs create, add and export. After the shared prefix, every name in these three groups is written in lowercase, with underscores between words, and all but `opusclip_whoami` continue with a verb and its object.